A bakery chain shares one config file between a VM and a Kubernetes cluster for its order-forecast commentary tool, which calls Claude with an Idira identity. The token fetcher finds the Idira agent in one place and not the other.

The socket path differs by platform. In Workload Identity Federation with Idira Secure Workload Access (SWA), spiffe-helper fetches the workload's token from the SWA Agent at the `agent_address` in `helper.conf`.

VMs and bare metal:

```text
agent_address = "/run/swa-agent/api.sock"
```

Kubernetes:

```text
agent_address = "/tmp/swa-agent/public/api.sock"
```

On Kubernetes, the spiffe-helper sidecar also needs the socket mounted into it. A `hostPath` volume mounts `/tmp/swa-agent/public` at the same path in the sidecar. The mount target is that directory rather than the `api.sock` file, so the mount keeps working when the SWA Agent restarts.